Of the 25-35 charts embedded in an equity research initiation report, four are required by name. Two cover revenue: a stacked area chart by product and a stacked bar chart by geography. Two cover valuation: a DCF sensitivity heatmap and the Valuation Football Field. Claude confirms that each one is embedded when it works through the report quality checklist of the initiating-coverage skill, published by Anthropic in the anthropics/financial-services repository.